A school-bus routing assistant answers a planner's question through a dozen Claude API calls, and the district wants to know what one finished route plan costs. The developer logged only the last call's input and output tokens, and the figure looks far too small.

Every response carries a `usage` object with five token counts, and each one bills at its own rate: uncached input, 5-minute cache writes, 1-hour cache writes, cache reads, and output. Cache writes are tokens stored by prompt caching, and cache reads are tokens served from it. Multiply each count by its rate to price a request, then add up all the requests that went into the route plan. That sum is the cost of the task. For the aggregate across traffic, the Usage and Cost Analytics API reports it.